Calling Claude Opus 5.6 through a cloud provider doesn't remove the need to retain data for 30 days, unless the organization is eligible for zero data retention with this model. A migration on such a platform might include a step to turn retention on. Two items deserve a look ahead of the switch on Amazon Bedrock: who is able to use the model in AWS GovCloud (US), and whether data retention was previously enabled for some other model, since that setting can also cover Claude Opus 5.6.